**Q: My impression is that Matillion only uses Claude to turn English prompts into new pipelines. Does it do anything for the pipelines a team already has?**

It does, and natural-language pipeline creation is only one use. Anthropic's Matillion case study lists three more kinds of pipeline work that Matillion, a data integration platform, does with Claude. First, it translates legacy codebases automatically, migrating existing ETL processes without anyone recreating them by hand. Second, it performs autonomous data operations, covering everything from sampling data to optimizing transformations. Third, it maintains and optimizes existing pipelines, continuously improving their performance and adapting them as requirements change. The first and third apply directly to work that a team has already built.